Claude Code Action lets Claude view GitHub Actions results on the pull request where it is tagged. The results it can access are workflow runs, job logs and test results. This ability has a condition, which is that the following permission must be configured:

```
actions: read
```

The action, published at anthropics/claude-code-action, covers this setup in its documentation under "Additional Permissions for CI/CD Integration."